**Registering an `Elicitation` command hook on macOS or Linux**

The `Elicitation` entry in a Claude Code settings file registers hooks that run when an MCP server requests user input, and its matcher is the MCP server name. This entry runs a script that answers a recurring form question from a server named `issue-tracker`:

```json
{
  "hooks": {
    "Elicitation": [
      {
        "matcher": "issue-tracker",
        "hooks": [
          {
            "type": "command",
            "command": "${CLAUDE_PROJECT_DIR}/.claude/hooks/answer-project-key.sh",
            "args": []
          }
        ]
      }
    ]
  }
}
```

Save the script in the project as `.claude/hooks/answer-project-key.sh` and make it executable with `chmod +x`.